**What does the Claude for Manufacturing intake skill do when there's no drawing revision, or the customer hints that a change is on the way?**

The `customer-inquiry-intake` skill in Anthropic's Claude for Manufacturing plugin logs both in its missing register, the list of items that need a question to the customer. If neither the drawing nor the RFQ (the customer's request for a quote) shows a revision, the row reads like this: "Drawing revision — the quote must state which revision it is priced to; should have come from the title block." A remark about a coming change, such as "engineering mentioned a possible change to the port thread", is also a missing-register row. It is recorded as a risk to the revision being quoted, with the customer's words as the source. Both rows go into the questions for the customer.